A newly hired admissions officer has several questions about the Claude account that her university set up for her, including who looks after it and what she can use in it. She isn't sure whom to ask and has been polling coworkers in the hallway.

For a Claude for Education plan account, Anthropic encourages users with any questions to contact their university's administrator or administrators. That fits how the product is arranged. The university's designated Primary Owner manages the account and its associated data, the university determines which Claude services and features are accessible, and the Claude for Education administrator is the contact for details of the agreement between Anthropic and the university. Her next step is to send her list of questions to the university's administrator.